A developer who wants to halt an agent partway through its work in Claude Managed Agents does so by sending the session a normal event. With the TypeScript SDK, the client passes the running session's ID to `client.beta.sessions.events.send()` along with a single event that signals the interrupt:

```ts
await client.beta.sessions.events.send(session.id, { events: [{ type: 'user.interrupt' }] })
```

The type of that event is `user.interrupt`.